**Reading curl errors `(28)`, `(7)` and `(60)` when testing the Agent Proxy**

Curl error `(60)` from a machine that shouldn't reach your self-hosted Agent Proxy for Claude Code (public beta) is a bad result: it is a certificate error, so the connection reached the listener. Errors `(28)` and `(7)` are the ones you want. To see which you get, pick a machine inside the proxy's private network whose address is outside the runners' range, and try the proxy's IP address, then the VM's IPv6 address in brackets:

```bash
curl --noproxy '*' -sS --connect-timeout 5 https://<proxy-ip>:8443
```